**Why one managed Boolean is dropped instead of enforced**

Assuming the restrictive value for a bad setting would backfire if doing so also unloaded the organization's own managed hooks. For that reason, one Claude Code key doesn't fail closed in the settings an administrator deploys: an invalid value, a Boolean in quotes included, is discarded and a warning is shown. The outcome differs when the invalid value arrives from an embedding host such as Claude Desktop, an IDE extension or an Agent SDK app, where user, project and local hooks can still be switched off. The key is `disableAllHooks`.